Notifications in the Intake & Assessment subskill of Anthropic's Prior Authorization Review skill (anthropics/healthcare repository) surround every external data lookup. Before each MCP or WebFetch call, Claude is told to inform the user which connector is being used and what data is being queried. After the results arrive, it is to display a brief summary of the findings. A success notification is also shown after each MCP connector invocation, and forgetting it is listed as a common mistake.